**Spinner tip and session-start notification text**

The spinner tip is the message Claude Code shows below the spinner when a signal in a plugin's `relevance` block matches during a session. For a `terraform-helpers` plugin with the topic `Terraform`, it reads:

```text
Working with Terraform? Install the terraform-helpers plugin:
/plugin install terraform-helpers@your-marketplace
```

The session-start notification is a single line that appears when a `cwd` (working directory) signal matches as the session begins:

```text
plugin suggestion: terraform-helpers@your-marketplace · /plugin
```